A chief of staff is drafting a plan to give several departments their own purpose-built agents. The department heads ask how long each rollout took at another company and whether anyone has done it beyond engineering.

Rakuten is an example she can cite. According to Anthropic's September 28, 2026 post, Rakuten uses Claude Managed Agents to run specialist agents across five areas: engineering, product, sales, marketing and finance. Each agent was deployed within a week.

Managed Agents is Anthropic's suite of composable APIs for building and deploying production-grade agents at scale, with secure sandboxing, authentication and tool execution handled for the customer. In her plan she should present the one-week figure as Rakuten's result as reported by Anthropic, and note that it applies to each agent.